`running` is the status that a Claude Managed Agents session reports while the agent is actively doing work. Its counterpart, `idle`, appears once the current task is finished and the agent awaits input. Receiving a new event moves the agent from `idle` to `running`, and it returns to `idle` when done. The full lifecycle shows the pair linked in both directions:

```
rescheduling -> running <-> idle -> terminated
```